**We're on Claude Platform on AWS. How do I create a memory store there? Is it the same bearer-token call as the direct Claude API?**

The path and body match, but the host and authentication differ. Post to the regional AWS host, sign with SigV4, and add your session token and workspace ID as headers:

```bash
curl https://aws-external-anthropic.$AWS_REGION.api.aws/v1/memory_stores \
    -H 'Content-Type: application/json' \
    -H 'anthropic-version: 2026-10-21' \
    -H 'anthropic-beta: agent-memory-2026-07-22' \
    --aws-sigv4 "aws:amz:$AWS_REGION:aws-external-anthropic" \
    --user "$AWS_ACCESS_KEY_ID:$AWS_SECRET_ACCESS_KEY" \
    -H "x-amz-security-token: $AWS_SESSION_TOKEN" \
    -H "anthropic-workspace-id: $ANTHROPIC_AWS_WORKSPACE_ID" \
    -d '{
          "name": "x"
        }'
```

The endpoint is in beta, which is why `anthropic-beta` is present; it accepts `agent-memory-2026-07-22` or `managed-agents-2026-04-01`. The result is a memory store, a named container for agent memories.